`error.details.error_code` is the response-body field where the Download Plugin Version Archive endpoint of Anthropic's Plugins API, available to Claude Enterprise organizations, reports its own error codes. The possible values are `cmek_key_disabled` with HTTP status 400, `cmek_key_network_blocked` with HTTP status 400, and `sandbox_egress_restricted` with HTTP status 403. The general HTTP errors can also be returned.